**Send Events and the session sandbox (Amazon Bedrock, beta)**

Send Events, the beta Managed Agents endpoint at `POST /anthropic/v1/sessions/{session_id}/events` on Amazon Bedrock, tries to start the session's sandbox when none is running. The exception is a request made up entirely of `user.interrupt` events, which makes no such attempt. When the session has no S3 resource and no S3 skills folder, the call can wait for the sandbox, and it can fail if the sandbox does not start.